Volunteers at an animal shelter want a button on their intake tool that produces an adoption-night slide deck. The developer knows that Claude has ready-made document expertise but cannot find where a request switches it on.

Agent Skills are the answer: pre-built packages of expertise for tasks such as creating documents. A Claude Messages API request names them in the `container` parameter, and its `skills` array specifies which Skills Claude can use. In the Python SDK, the PowerPoint Skill is listed like this:

```python
response = client.messages.create(
    model="claude-opus-5-6",
    max_tokens=16000,
    container={
        "skills": [{"type": "anthropic", "skill_id": "pptx", "version": "latest"}]
    },
    messages=[{"role": "user", "content": "Create a slide deck for adoption night"}],
    tools=[{"type": "code_execution_20260521", "name": "code_execution"}],
)
```

Listing the Skill is half of the setup. Skills require code execution, so `tools` enables the code execution tool, and the model must be one that supports that tool.